**`allowManagedPermissionRulesOnly` does not cover MCP servers**

`allowManagedPermissionRulesOnly` is a managed Claude Code setting about permission rules: it limits which allow, ask and deny rules from developers' settings apply. It doesn't lock down the MCP server allowlist, the list of MCP servers that users can add. An administrator who wants that list locked sets a separate managed key, `allowManagedMcpServersOnly`, which makes the managed MCP allowlist the only one that applies.